**What does the JSON look like when Claude asks my browser to upload a file? I'm writing the handler.**

Once `file_upload` is enabled on the browser use tool (`browser_toolset_20260801`; the member is off by default), the request arrives as a `tool_use` block:

```json
{
  "type": "tool_use",
  "id": "toolu_01N7gVzFEfZjLjgsYwnrPgrF",
  "name": "file_upload",
  "toolset_name": "browser",
  "input": {
    "target": { "type": "ref", "ref": "ref_12" },
    "paths": ["/home/user/uploads/summary.pdf"],
    "tab_id": "tab-2"
  }
}
```

`name` gives the member, and `toolset_name` marks the call as belonging to the browser toolset. Within `input`, `target` references the file-input element, `paths` lists files on the filesystem where your handler runs, and the optional `tab_id` picks the tab. A call may carry `document_ids`, identifiers for files your application staged, in place of `paths` or alongside it.